**Claude Platform on AWS: do model IDs need the `anthropic.` prefix?**

No. On Claude Platform on AWS, the Anthropic-operated service reached through AWS infrastructure, model IDs are the bare first-party strings with no provider prefix, such as `claude-opus-5-6` and `claude-sonnet-5-6`. The `anthropic.` prefix belongs to Amazon Bedrock model IDs, so drop it if you are carrying code over from Bedrock. In Python, the bare ID goes straight into `model`:

```python
from anthropic import AnthropicAWS

client = AnthropicAWS()
client.messages.create(
    model="claude-sonnet-5-6",
    max_tokens=1024,
    messages=[{"role": "user", "content": "Hello"}],
)
```

This example expects `AWS_REGION` and `ANTHROPIC_AWS_WORKSPACE_ID` to be set in the environment.